**A dog-daycare scheduler that says "done" too soon**

Staff at a dog daycare see "schedule complete" while the agent is actually waiting for permission to move a booking. Their Go program follows a Claude Managed Agents session and quits at the first sign that the session has gone quiet.

An idle status carries a reason. On a `BetaManagedAgentsSessionStatusIdleEvent` in the Go SDK, read `event.StopReason.Type`. The value `"requires_action"` means the session is waiting on the client, so streaming continues. Every other value ends the loop.

```go
tail:
for stream.Next() {
    event := stream.Current()
    switch event := event.AsAny().(type) {
    case anthropic.BetaManagedAgentsSessionStatusIdleEvent:
        if event.StopReason.Type != "requires_action" {
            break tail
        }
    }
}
```

The `tail` label makes the `break` leave the `for` loop rather than only the `switch`. Paused calls are not answered in this idle case; each one gets its allow or deny confirmation at its own event.